**PromQL for sessions pending on on-demand runners**

Take the highest pending-session count per namespace, keep only orchestrator instances whose `connected` metric reached 1 within the last 2 minutes, and compare the result with 0:

```text
max by (namespace) (claude_code_self_hosted_orchestrator_pool_pending_sessions and on (instance) max_over_time(claude_code_self_hosted_orchestrator_connected[2m]) == 1) > 0
```

Paired with `for: 10m`, that expression is the Prometheus alert `ClaudeOrchestratorSessionsWaiting` for Claude Code self-hosted environments, a public beta for Team and Enterprise plans. No namespace edit is required. Use it only where an autoscaling orchestrator starts runners on demand, not for a fixed fleet of runners.